**Buckets and keys in Enterprise Frontier Safeguards**

Enterprise Frontier Safeguards (EFS), a beta offering on Claude Platform, draws on two kinds of cloud resource that an organization brings: a storage bucket and an encryption key. Only the first is mandatory. EFS cannot be used without a bucket that the organization owns, whereas a workspace with no key of its own falls back to an Anthropic-managed key.

Both resources are added in one place. In the Claude Console, open the Data retention page at platform.claude.com/data-controls/retention and select **Organization** at the top.

A customer-managed key starts its life outside Anthropic. The organization creates it in its own key management service and afterward registers it with Anthropic under **Encryption keys**. Registration makes the key available for selection in a workspace's **Encryption key** setting.

Customer-owned storage can be set up on Amazon S3 or on Google Cloud Storage, each with its own setup steps. A check named **Test setup** acts as the gate: workspaces can use the bucket only after it passes. When a bucket can't be selected during workspace creation, the first thing to confirm is that it passed this check. The Anthropic account team is the contact if that doesn't explain the problem, or if the Claude Console doesn't finish creating the workspace.

The choice of bucket is hard to reverse. As soon as a workspace uses the bucket, it becomes tied to that organization, and administrators should plan as though the tie is permanent.